# Rehearsal debrief: four misses on a Kubernetes test cluster

An operations team practiced its self-hosted Claude Managed Agents upgrade from 0.16.0 to 0.20.0 on a test cluster that uses `egress.mode: gateway`. The debrief recorded four items to fix before the production run.

**Retention was changed too late.** The team set `dispatcher.retentionDays` to `0` only in the values for the new release. Releases up to 0.17.0 can delete files that a session still needs when that value is above `0`, so the change must be applied to the old release, through Argo CD or a similar tool where one is in use. One agent in production is paused, so the value stays at `0` until that agent's sessions have run again.

**Nobody copied orphaned workspaces.** Upgrading from 0.16.0 or earlier can permanently delete the `/workspace` volumes of sessions that were deleted or lost in a restore. Needed files must be copied while the old release is still running.

**Sandboxes didn't start.** They could reach NodeLocal DNSCache. With `egress.mode` at `closed` or `gateway`, sandboxes don't start if node-level DNS or the internet over IPv6 is reachable. The team will run the startup checks itself and close each open route. Production preloads images on nodes, so every sandbox values file also needs `image.pullPolicy` set to `IfNotPresent`.

**The egress gateway settings were stale.** The chart refused an IPv6 entry in `egress.gateway.internalCIDRs`, which must be deleted. The team will confirm that the gateway reaches the Kubernetes API, DNS, and the server without that list. Because the command passed `--reuse-values`, `egress.gateway.resources.limits.memory` must be set to `1Gi`; with less, the gateway can run out of memory and cut off sandboxes. Both gateway items apply to upgrades from 0.17.0 or earlier.